# Questions and answers: who does what in Agent Battle

Agent Battle is a Minecraft workshop on Claude Managed Agents in the anthropics/cwc-workshops repository. Its `/cwc-setup` Claude Code command has Claude set up the software stack while leaving certain actions to the participant.

**Can Claude accept the Minecraft EULA to save time?**
The command forbids it. Setup requires `MINECRAFT_EULA` to equal `accept`, but Claude is told to present https://www.minecraft.net/eula, ask whether the participant agrees, and neither set the variable nor assume agreement. In the command's words, "the user has to affirmatively accept the EULA themselves," which they do by running `export MINECRAFT_EULA=accept`.

**Will Claude write the agent during setup?**
Its role under this command is setup only. It is instructed not to edit `my_agent.py`, the file that holds the agent's configuration, and not to propose content for `AGENT["system"]`. The reason given is short: "That's the workshop."

**Who starts a run?**
The participant does, because Claude is told to hand off after `▸ ready` and not to launch the agent. There are two ways to invoke the script:

```bash
python3 my_agent.py
python3 my_agent.py --eval
```

The first form plays a 5-minute run and posts it to the leaderboard. The best run is the one that counts, so participants can iterate freely. With `--eval`, the script performs no run and returns a scorecard in roughly 30–60 seconds.

**How is the API key handled in the chat?**
The command tells Claude never to echo the value of the participant's `ANTHROPIC_API_KEY` into the conversation.